**Q: Could someone give me a curl command for updating a Claude Tag Slack channel that I can adapt?**

Here is a call to the Claude API's beta Update Slack Channel endpoint:

```bash
curl https://api.anthropic.com/v1/organizations/claude_tag/slack_channels/$ID \
    -H 'Content-Type: application/json' \
    -H 'anthropic-version: 2026-10-21' \
    -H 'anthropic-beta: experimental-claude-tag-2026-10-21' \
    -H "Authorization: Bearer $ANTHROPIC_API_KEY" \
    -d '{
          "settings": {}
        }'
```

Set `ID` to the channel's identifier, which starts with `slch_`, and `ANTHROPIC_API_KEY` to your key, which travels as a bearer token in the `Authorization` header. The endpoint's method is POST, which curl uses here because of `-d`. The `settings` object is empty in this command, so add the settings you want to change. Omitted settings stay unchanged, and those sent as `null` are cleared and inherited.